**Event ID and result: two writes, each before an action**

The event ID of a tool call and the call's result are the two things that a Claude Managed Agents client stores in order to run each call once in a session with async tools. Timing matters for both. The ID is written before the call is started, and the result is written before it is sent. The storage must outlive the client. These records are needed because several idle events can list one and the same call, even a call that the client has already started.